**A repeatable check before pushing changes**

Before every push, a freelance web developer retypes roughly the same request: look at whatever I changed and tell me what is wrong. She would like one Claude Code shortcut that finds the modified files itself. The plugin-dev plugin's command-development skill, in anthropics/claude-plugins-official, offers this as its "Review Pattern" for slash commands.

The frontmatter sets `allowed-tools: Read, Bash(git:*)`, permitting the Read tool and git commands. The inline ``!`git diff --name-only` `` runs bash before Claude processes the command, so the list of changed files is injected into the prompt. Claude is then asked to review each file on four points and give specific feedback per file.

```markdown
---
description: Review code changes
allowed-tools: Read, Bash(git:*)
---

Files changed: !`git diff --name-only`

Review each file for:

1. Code quality and style
2. Potential bugs or issues
3. Test coverage
4. Documentation needs

Provide specific feedback for each file.
```